Who decides whether a prompt or tool response gets through to Claude in a Claude Enterprise organization with inline enforcement turned on? The call belongs to the organization's data loss prevention (DLP) server, which chooses to block or allow. Claude's role is to carry out that choice in real time, stopping unapproved content before it arrives. Anthropic built this arrangement into inference hooks, in beta as of August 5, 2026.